**I only care about the banking plugin. Can I skip the "financial analysis" one in Cowork?**

Don't skip it; install it first. Financial analysis is the core plugin of Anthropic's financial services set for Cowork, and the add-on plugins (investment banking, equity research, private equity) use the shared tools and data connectors it provides. It includes all the shared MCP connectors, which are the links Claude uses to reach third-party financial data providers. It's also useful in its own right: it builds comparable company analyses, DCF (discounted cash flow) models, LBO (leveraged buyout) models, and 3-statement financials. Once the core is in place, add the investment banking plugin on top. Have a qualified professional review any models it produces before they inform a decision.